**Usage analytics in the Enterprise Admin Console**

Usage analytics is an optional feature of the Enterprise Admin Console, the web-based tool for managing Claude Desktop on 3P (Claude Desktop on a third-party provider). It is off by default. Admins who want usage reporting by user or team should also look at their provider, because cost attribution tools differ from one provider to another. The providers include Amazon Bedrock, Google Cloud's Agent Platform, and Microsoft Foundry.